**Q: We agree a trend is significant. What choices does Anthropic's competitive-brief skill lay out for reacting to it?**

The competitive-brief skill in the product-management plugin gives four strategic responses to a significant trend:

- **Lead**: invest early and try to define the category or approach. This is high risk and high reward.
- **Fast follow**: wait for early signals of customer demand, then move quickly. The risk is lower, but it is harder to differentiate.
- **Monitor**: track the trend without investing yet, and set triggers for when to act.
- **Ignore**: explicitly decide that the trend is not relevant to your strategy, and document why.

Even Ignore is a recorded decision, since the skill asks for the reasons to be written down.